Expanding a Claude Skill deepens its vocabulary in specific areas or adds the user's quality standards and specific examples to its instructions or framework. The additions help Claude understand the desired output more clearly. For a design Skill, a user could ask Claude to add data visualization techniques, covering chart styling, dashboard layouts and ways to make numbers more compelling visually, or to add industry-leading financial design exemplars to the reference library for fintech work.